A print shop's two Macs are both meant to host a proofreading agent that remembers client style choices, and both already have entries in `/etc/synthetic.conf`. The developer needs to know whether to append the `mnt` entry anyway.

That entry makes macOS create `/mnt`, which the self-hosted worker needs for memory stores in Claude Managed Agents (beta). Run `cat -et /etc/synthetic.conf`, which prints a tab as `^I` and a line end as `$`. Two results rule out appending:

- A line reading `mnt^ISystem/Volumes/Data/mnt$` means the step is already complete. Move on to creating the link with `apfs.util -t`.
- Any other line that starts with `mnt` means something else on that Mac already defines `/mnt`. Stop the setup.

The first Mac shows the exact line, so setup continues there. The second has a different `mnt` line, so the developer stops.